Whether to inspect the last content block before retrying a truncated Claude Messages API response depends on the kind of tools in the request. Without strict tools, test `response.content[-1].type == "tool_use"` in Python, and resend with a larger limit when it is true, since that is how you get the full call. Strict tools make the test unreliable: the interrupted call may be left out altogether, so resend with a larger limit every time. Resumable Messages (beta) has its own procedure. The truncation itself is reported as `stop_reason: "max_tokens"`.